**Four assumptions about scripts that fail in Claude Managed Agents**

With async tools in Claude Managed Agents (beta, header `managed-agents-2026-04-01`), the agent starts scripts, and the scripts make the tool calls. After most stops, such as a refusal or a `billing_error`, those scripts stay open. An `exhausted` error is a `session.error` event whose `retry_status` has the type `exhausted`.

*"Scripts outlive every interrupted turn."* They don't. When a safety check by Anthropic ends the turn with a `session.error` event, the server ends the thread's scripts and closes their calls.

*"An error has the same effect on every thread."* Input that the Messages API can't accept is a counterexample. A rejected image, document, URL, or file is a stop on the primary thread. On a subagent's thread, that `exhausted` error isn't a stop, and the server ends the scripts and closes their calls.

*"A message after a stop clears the scripts."* On the primary thread, that happens at one kind of stop only: an `exhausted` error from outside a model request that isn't another listed stop and doesn't end scripts outright. The message must also come before the thread goes idle, and a script that waits only on you stays open. This rule doesn't apply when the error comes as the thread starts to run again.

*"`retries_exhausted` means that nothing is open."* An `exhausted` error from outside a model request can come right after you answer the last call that waits on you, or after the server resumes its work on a `running` thread. The idle event then has `retries_exhausted` although scripts are still open.